A worker inside a freshly launched Claude Managed Agents self-hosted container has to learn which work item, session and environment it serves, and it needs a credential. The orchestrator supplies these as environment variables taken from the polled `work` item. The session ID sits at `work.data.id`, while `work.id` identifies the work item. In a Python orchestrator, the item-derived values look like this:

```python
env = {
    "ANTHROPIC_WORK_ID": work.id,
    "ANTHROPIC_SESSION_ID": work.data.id,
    "ANTHROPIC_ENVIRONMENT_ID": work.environment_id,
    "ANTHROPIC_WORK_SECRET": work.secret,
}
```

One more variable does not come from the item: the orchestrator passes `ANTHROPIC_BASE_URL` through to the container.